**Q: I put `CLAUDE_CONFIG_DIR` = `~/claude-work` in the Claude Code VS Code extension's environment variables. Shells expand the tilde, so surely the extension does too?**

It doesn't. The Claude Code VS Code extension doesn't expand `~`, and it ignores a relative value, so `CLAUDE_CONFIG_DIR` needs an absolute path there.

The setting is `claudeCode.environmentVariables`, which sets environment variables for chat panel sessions. It defaults to `[]`, an empty list, and each entry is an object with a `name` field and a `value` field. Write out the full path:

```json
"claudeCode.environmentVariables": [
  { "name": "CLAUDE_CONFIG_DIR", "value": "/home/dana/claude-work" }
]
```